**Why the Redis client must return strings for Agent SDK transcript storage**

When the Claude Agent SDK for Python's example Redis store reads a transcript back, it fetches list elements with `LRANGE` and parses every one with `json.loads`. It expects those elements as `str` and not as `bytes`, so `decode_responses=True` is a required setting on the client. The class with this requirement is `RedisSessionStore`, a reference `SessionStore` adapter (example code, not production-maintained). Once built, the store goes into the `session_store` option that `query()` receives.

```python
import redis.asyncio as redis
from claude_agent_sdk import ClaudeAgentOptions
from redis_session_store import RedisSessionStore

store = RedisSessionStore(
    client=redis.Redis(host="localhost", port=6379, decode_responses=True),
    prefix="transcripts",
)
options = ClaudeAgentOptions(session_store=store)  # pass to query()
```